# Typical Message Batches API workloads

Four kinds of work are a natural match for the Message Batches API, Claude Platform's asynchronous way to process Messages requests in bulk:

- Large-scale evaluations with thousands of test cases
- Moderation of large volumes of user-generated content
- Data analysis that produces insights or summaries for large datasets
- Bulk content generation, such as product descriptions or article summaries

What they share is high volume, no need for an immediate response, and an interest in cost efficiency.